Nadia's company is on Claude Platform on AWS and keeps its AWS KMS keys in a central account, separate from the account of the Workspace she is setting up. She wants to know what to enter for the key and when she can attach it.

The Anthropic Terraform provider's documentation for the `anthropic_workspaces` data source covers this under `external_key_id`, the field that references a Workspace's customer-managed encryption key. On Claude Platform on AWS, the value for an AWS KMS key is the key's ARN. The organization's own key must be a single-Region key in the same Region as the Workspace. Because Nadia's key is outside the Workspace's AWS account, it can be attached only by updating an active Workspace. The key is validated against the Workspace at attachment, so a key-policy problem is reported as an error on that request.